Copying data from Claude Cowork's retired Dispatch feature into a project doesn't run your scheduled tasks. What you receive is a written record of each task's job, its timing, and the folders it uses, with one-time tasks left out. That record is the scheduled-tasks file created by the "Copy to project" option in Claude Desktop, which is offered on Pro, Max, and Ultra plans.